**Shape of the client's reply to `elicitation/create`? Can values be nested objects?**

The reply is an `ElicitResult`, and its values cannot be nested objects. In the Model Context Protocol (MCP) 2026-07-28 schema, `elicitation/create` is the server's request for more information from the user, and the client returns this:

```ts
interface ElicitResult {
  action: "accept" | "decline" | "cancel";
  content?: { [key: string]: string | number | boolean | string[] };
}
```

`action` is required and `content` is optional. Each value in `content` may be a string, a number, a boolean or an array of strings. A multi-field reply can mix these types:

```json
{
  "action": "accept",
  "content": {
    "name": "Monalisa Octocat",
    "email": "octocat@github.com",
    "age": 30
  }
}
```